# How to set a Go SDK version floor for agent memory, dreaming, Files and Skills

These steps find the oldest release of the Anthropic Go SDK (anthropic-sdk-go) that covers a project's memory features. Work through them in order and keep the highest version that applies.

1. **Start with memory itself.** Claude Managed Agents (CMA) Memory entered public beta in the Go SDK with version 1.38.0, released 2026-04-23. It arrived as a beta feature, and nothing older than 1.38.0 includes it.

2. **Check the beta header.** If the project relies on the SDK's `agent-memory-2026-07-22` beta header, raise the floor to 1.56.0, which added it on 2026-07-02.

3. **Add dreaming if you create dreams.** Support for dreaming appeared in version 1.57.0 on 2026-07-10.

4. **Decide where a dream's output goes.** Dream creation gained `output_behavior` in version 1.63.0 (2026-08-10). That setting selects one of two results: a new memory store is created, or the input store is updated in place. A project that makes this choice needs 1.63.0, since 1.57.0 predates the setting.

5. **Account for Files and Skills.** The Files API and the Skills API became generally available in version 1.65.0 on 2026-08-19, the release that also added the computer use and browser use toolsets.

6. **Account for self-hosting.** Self-hosted sandbox memory for Managed Agents came in version 1.66.0, together with Managed Agents web search config. Versions 1.65.0 and 1.66.0 share the date 2026-08-19, so confirm the version number and not only the day.

As an example, an agent that uses memory in a self-hosted sandbox and updates its input store in place when dreaming passes steps 1, 3, 4 and 6, which sets its floor at 1.66.0.